**How long do I have to answer a tool call that came from Claude's code? My job queue can add a few minutes.**

About 4 minutes in total, and some of it is gone before you see the request. In programmatic tool calling on the Claude API, Claude's code pauses in a code execution container while it waits for your `tool_result`. The pending call times out after about 4 minutes and raises a `TimeoutError` inside that code. The clock starts when the code makes the call, which is earlier than the moment the paused response reaches your client, so queue time and tool time together must fit in what remains.

Don't schedule against `expires_at` in the paused response's `container` object. That timestamp falls after the call times out, so a result sent before it can still be too late.